SS&C Black Diamond Wealth Solutions can be connected with Claude, according to a partner statement on Anthropic's Claude for Financial Advisors page. The statement says the connection "allows advisors to bring client and portfolio information into their workflows." It names two results: preparation time is reduced, and the advisors remain in control.